Priya leads a small platform team and has an hour to show two colleagues what extra capabilities actually do for an AI agent. Her past attempts compared different demos on different tasks, so nobody could tell which change caused which improvement.

The guided demo in Anthropic's `anthropics/agent-sdk-workshop` repository, found in the `01-guided-demo` folder, fits this need. It holds everything steady except one variable. There is one agent and one task, which is preparing a company briefing, and the demo is run four times. Between runs the learner flips a single switch, then watches the agent get progressively better at the briefing. Because the task stays the same, Priya's colleagues can attribute each improvement to the switch that was just turned on.